An IT administrator is compiling a list of the automated identities in his firm's Anthropic organization, and beside each one he wants to note the standing it has across the whole organization. In the Anthropic Terraform provider, such an identity is a service account, a named non-human identity within the caller's organization, and the `anthropic_service_account` data source reports what he needs in its `organization_role` attribute. This String gives the service account's org-level role. Two values are available, "admin" and "developer", so his column will hold one of those two words for each account. He supplies the account's ID in the required `service_account_id` argument and reads `organization_role` back. The attribute is read-only in this data source, which means it reports the role and does not set it.